Anything outside the destinations named in the tunnel network requirements should be unreachable from the proxy and from cloudflared, two components that run in a Claude Platform MCP tunnel stack (the feature is in research preview). The enforcement mechanism depends on the deployment type. A Docker Compose deployment relies on firewall rules on the host, and a Kubernetes deployment uses NetworkPolicy.